**Q: With `ANTHROPIC_BASE_URL` pointed at our gateway, which model handles Claude Code's background work, like session titles?**

In the Anthropic Messages format, which that variable selects, Claude Code normally runs background tasks on the main model. It switches to the default Haiku model only when two conditions both hold: an Anthropic Console key comes from `ANTHROPIC_API_KEY` or `apiKeyHelper`, and `ANTHROPIC_AUTH_TOKEN` is unset. A developer who has `ANTHROPIC_AUTH_TOKEN` set therefore gets the main model for these tasks, even with a Console key available. All of this applies only when nothing is pinned: if `ANTHROPIC_DEFAULT_HAIKU_MODEL` names a model, Claude Code uses that one for background tasks.